**When Claude's reasoning comes back encrypted**

Now and then, an application that uses extended thinking on the Claude API receives encrypted data in place of readable reasoning. The reason is that safety systems have flagged Claude's internal thought process for that request. The encryption can cover the whole thinking block or only part of it, and it is an occasional event. The encrypted portion arrives in the response's content list under its own block type, which is named `redacted_thinking`.